**Mode**, found under **Failure handling** on the Inference hooks settings page for Claude Enterprise, offers **Shadow mode**, **Allow the request** and **Block the request**. Choosing **Shadow mode** means the AI security server's denies block nothing. Prompts begin flowing to that server only after **Enforce verdicts** is turned on; with it off, the server is never contacted. Picking **Allow the request** or **Block the request** ends shadow mode, and verdicts are enforced again once enforcement is on.